**Q: Our service is still on `claude-opus-4-6`. Do we have to move to a newer Opus before we can get JSON that matches a schema?**

You can stay where you are, since `claude-opus-4-6` supports structured outputs, the Claude API feature that makes a response follow a JSON schema sent with the request. The supported Opus models are:

- `claude-opus-5-6`
- `claude-opus-5-5`
- `claude-opus-5`
- `claude-opus-4-8`
- `claude-opus-4-7`
- `claude-opus-4-6`
- `claude-opus-4-5-20251101`

If you upgrade later to any of the newer Opus models above, structured outputs is available there too. Watch the Opus 4.5 entry: its identifier carries a date suffix, `claude-opus-4-5-20251101`, while the other six listed IDs have none.